**Which networks does iHatePosting cover? Need Bluesky and LinkedIn company pages.**

Both Bluesky and LinkedIn pages are on the list. According to its Claude marketplace listing, the iHatePosting plugin, a social media automation skill for the iHatePosting CLI (command-line interface), works across 15 platforms:

- X
- LinkedIn (profiles and pages)
- Instagram
- Facebook
- Threads
- YouTube
- TikTok
- Pinterest
- Bluesky
- Mastodon
- Google Business
- Discord
- Slack
- Telegram
- Tumblr

LinkedIn counts once toward the total of 15, with profiles and pages both covered under that entry. The plugin, made by Parag Hasmukhbhai Gajera, is described as scheduling posts, managing integrations, uploading media, and tracking analytics across these platforms.